**Q: How do I limit which built-in tools my agent gets in the Claude Agent SDK for TypeScript? Can I turn them all off?**

Use the `tools` option, added in version 0.1.57. It specifies the exact set of built-in tools available to the agent and takes three forms:

```ts
tools: ['Bash', 'Read', 'Edit']                   // strict allowlist
tools: []                                         // disable all built-in tools
tools: { type: 'preset', preset: 'claude_code' }  // all default tools
```

The empty array is the form that turns everything off. Omitting `tools` does something very different: it preserves the earlier behavior, in which all built-in tools are available. In that case you can still filter them with `disallowedTools`. Choose a list when you want to name precisely what the agent may have.